**What users see under `mcp__memory`**

When an organization adds `mcp__memory` to `disabledBuiltinTools` in Claude Desktop on third-party (3P) 19.9903.0 or later, the **Use memory in sessions** toggle in **Settings > Your Claude** appears off and locked, with the line "Your organization manages this setting." The **Claude's memory** page shows no notes. Nothing is erased, though. The note files remain on the device, and Claude goes back to using them after the administrator removes the entry.